**`/code-review ultra` and `/ultrareview`**

`/code-review ultra` is the Claude Code command for ultrareview, the research preview feature that runs a deep, multi-agent code review in a cloud sandbox. `/ultrareview` is an alias for the same command, with one condition: the alias exists when ultrareview is available to your account.

```text
/code-review ultra
```

```text
/ultrareview
```

On an account with ultrareview available, either form starts the same review.